**Incident review: empty reasoning panel after a move to Claude Sonnet 5**

*What happened.* A chat product built on the Claude API shows summaries of Claude's thinking in a side panel. After a move from Claude Sonnet 4.6 to Claude Sonnet 5, the panel went blank.

*Cause.* The requests never set `thinking.display`, the field that selects the text in thinking blocks. Claude Sonnet 4.6 defaults to `"summarized"`, as do Opus 4.6, Opus 4.5 and Haiku 4.5. Claude Sonnet 5 defaults to `"omitted"`, which leaves the blocks empty. It shares that default with Sonnet 5.5 and 5.6, Opus 4.7, 4.8, 5, 5.5 and 5.6, Haiku 5.5, Fable 5, 5.1 and 5.2, Mythos 5, 5.1 and 5.2, and Mythos Preview.

*Fix.* The team set the value explicitly:

```json
{"thinking": {"type": "adaptive", "display": "summarized"}}
```

The team also checked whether the fix suits message threads, which use the `thread` field. A thread's `thinking` configuration is fixed, but `display` and `block_binding` are exempt, so `display` can change there. Switching `type` within a thread is not an option.

*Second finding.* A quick-reply mode sent `{"type": "disabled"}` to Claude Sonnet 5 while keeping thinking block clearing in `context_management`. Those requests returned 400 errors, because clearing requires thinking to be on. The mode now omits the clearing setting.

*Follow-up.* Long chats use compaction. For both the `compaction` field and a `compact_20260112` edit, the summary call inherits the request's `thinking` setting and stays within `max_tokens`, so the team reviewed that limit as well.